**`output` and `thinking` counters inside `ask()` (Claude API, Python SDK)**

`output` and `thinking` are the two accumulators in Anthropic's per-turn thinking report. `ask()` handles one user question, so setting both to zero at its start, ahead of `while True:`, scopes them to a single turn. They grow immediately after each `send()`, a helper that wraps `client.messages.create`, and are printed once the loop exits.

```python
def ask(question: str) -> None:
    messages.append({"role": "user", "content": question})
    output = thinking = 0
    while True:
        response = send()
        output += response.usage.output_tokens
        if details := response.usage.output_tokens_details:
            thinking += details.thinking_tokens
        messages.append({"role": "assistant", "content": response.content})
        if response.stop_reason != "tool_use":
            break
        ...  # append tool results
    print(f"Turn: {output} output tokens, {thinking} for thinking")
```